User approval has to come before either YAML file is changed when Claude registers a notebook in the Claude Cookbooks. A new author's record for `authors.yaml` is presented first and written only once the user accepts it. The draft entry for `registry.yaml` is presented next, and Claude uses the Edit tool to append it after the user signs off. The `add-registry` slash command, `.claude/commands/add-registry.md`, sets this order.